A marketing coordinator at a wealth firm has a Python file, a long policy document, a logo and a font, all meant to help Claude produce client one-pagers. He doesn't know how to arrange them.

The skill-creator skill in Anthropic's financial-services repository lays out the structure. A skill, the package that extends Claude's capabilities, is a folder holding one required file, `SKILL.md`, plus optional bundled resources in three subfolders:

- `scripts/` holds executable code (Python, Bash, etc.), so the Python file goes here.
- `references/` holds documentation intended to be loaded into context as needed, which suits the policy document.
- `assets/` holds files used in output, such as templates, icons and fonts, so the logo and font belong here.

Only `SKILL.md` is mandatory; a skill that needs no code, documentation or output files can leave those folders out.